Before an investment committee meeting, a managing director wants a one-line verdict on a valuation workbook without reading every row of the review.

The audit-xls skill, in the earnings-reviewer plugin of Anthropic's GitHub repository anthropics/financial-services, provides that line when the audit runs at model scope, which means the whole workbook including financial-model integrity checks. It tells Claude to place this summary before the findings table:

> Model type: [DCF/LBO/3-stmt/...] — Overall: [Clean / Minor Issues / Major Issues] — [N] critical, [N] warnings, [N] info

The line has three parts. The first names the model type, such as discounted cash flow (DCF), leveraged buyout (LBO) or 3-statement. The second is an overall rating of Clean, Minor Issues or Major Issues. The third counts findings at each severity level. The skill asks for this line at model scope; its narrower scopes cover a selected range or one sheet.